**What `dataSharingEnabledProvider` = `ANTHROPIC` is needed for**

Setting `dataSharingEnabledProvider` to `ANTHROPIC` through Google's `setPublisherModelConfig` API turns on data sharing, and it has to be done separately for every model and every location that a project uses. Three other actions come before it: linking the project on the Verification Portal's Linked accounts page, switching on the tier on the Programs page, and accepting the Advanced AI Safety Addendum on the Claude model in Model Garden. Repeated project by project, these actions activate Anthropic's Cyber Verification Program on Google Cloud Agent Platform.